**Q: I believe EULER for Partner Managers can show all of our partners at once, not just one at a time. True?**

True. That view comes from the `portfolio-pulse` skill in the EULER for Partner Managers plugin, listed in the Claude marketplace. Working through EULER MCP tools, it generates a one-screen pulse, or overview, of a customer's entire partner portfolio. Four things appear in it: totals, top performers, who needs attention, and coverage gaps. This differs from the plugin's `generate-qbr` and `partner-briefing` skills, each of which is about a specific partner.